**Q: I noticed some tools for the NetSuite plugin in the Claude marketplace end in "_app". There are three of those, correct?**

Correct. The NetSuite listing in the Claude marketplace includes three app tools, meaning tools whose names end in `_app`:

```
ns_selector_app
ns_report_filters_app
ns_prompt_library_app
```

They are the last three entries in the listing's set of 17 tools. Their names are also written differently from the rest. The app tools use lowercase words joined by underscores, as in `ns_report_filters_app`, whereas the other 14 use mixed case after the prefix, as in `ns_runReport`. Like every tool on the NetSuite listing, each one starts with `ns_`.